**No OAuth details to fill in**

Staring at fields for a client ID and a refresh token, the developer of a customer-feedback sorter realizes she has neither. All she holds is one fixed key for Linear, where the agent turns feedback into issues.

A fixed key calls for the `static_bearer` credential in Claude Managed Agents (beta, header `managed-agents-2026-04-01`). It is meant for MCP servers that accept an unchanging bearer token, such as an API key or a personal access token, and it involves no refresh flow. In Python, with `vault` as the user's credential collection:

```python
bearer_credential = client.beta.vaults.credentials.create(
    vault_id=vault.id,
    display_name="Linear API key",
    auth={
        "type": "static_bearer",
        "mcp_server_url": "https://mcp.linear.app/mcp",
        "token": "lin_api_your_linear_key",
    },
)
```

When the agent connects to that URL at session runtime, the token is injected automatically. `token` is write-only and never comes back in API responses.